**"Generate an AI policy": its goal**

"Generate an AI policy" is a Claude Academy use case for nonprofits that need governance for their AI tools. Its goal is a framework, created with Claude, that does three things: it protects the organization's mission, it respects the organization's community, and it enables the team to use AI responsibly and effectively. Legal compliance varies significantly by location, so legal counsel should review the resulting policy before the board adopts it.